Imagine a Claude Messages API request that declares a remote Model Context Protocol (MCP) server called `example-mcp` but keeps it turned off. Under `mcp-client-2025-04-04`, the deprecated version of the beta MCP connector, the server definition carried `"tool_configuration": {"enabled": false}`. After migration, that off switch moves out of `mcp_servers`, and the `tools` array receives this object:

```json
{"type": "mcp_toolset", "mcp_server_name": "example-mcp", "default_config": {"enabled": false}}
```

The object is an MCPToolset, and the field that now holds the `false` value is `default_config.enabled`.